A novel-writing companion works through a manuscript chapter by chapter. Its developer wants history condensed only at chapter breaks, never mid-scene, and doesn't want the author staring at a spinner while that happens.

On-demand compaction suits both wishes. Compaction means replacing earlier messages with a summary, and on September 14, 2026 the Messages API gained the ability to do it on request, in beta on the Claude API. The request needs the `compact-2026-09-04` beta header and the top-level `compaction` parameter. The API answers with a signed `compaction` block that summarizes the messages sent.

Timing belongs to the developer, so the app can trigger compaction when the author marks a chapter finished. The compaction request can also run in the background while the author carries on. Later requests send the block first, in place of the summarized messages.